**Q: Can I split my Claude Enterprise Analytics API session data at November 20, 2026 into "old rule" and "new rule"?**

No clean cutoff exists. The change announced that day redefines when a chat in Chat and Cowork unified counts as a session: it is now triggered by Claude successfully running a Bash command or creating or editing a file on a UTC day, rather than by the chat moving into a Cowork cloud session. The change reaches chats gradually, and existing chats can switch later than new ones. Each chat follows the previous rule until the change reaches it. Activity from before that point is not recounted, and the API does not show which rule a given chat follows, so you cannot filter on it.